Under programmatic tool calling in the Claude Messages API, code that Claude wrote makes the tool call and waits about 4 minutes for the result. That result must be final, because such a call can't be async. Work that ends within the wait gets one final result when it's done. Longer work gets one final result inside the wait that says the work continues. Claude can then fetch the output from a later tool call, for example to a tool that reports the work's status.